A platform engineer keeps raising the connection limit for one sluggish MCP (Model Context Protocol) server in her Claude Agent SDK deployment. She would like to deal with the slow start itself instead of only waiting longer.

In the Agent SDK, connections to stdio, HTTP, and SSE servers in `options.mcpServers` time out after 30 seconds by default, and the `MCP_TIMEOUT` environment variable (in milliseconds) extends that limit. For a server that needs more startup time, three other measures are worth considering alongside it.

She can switch to a lighter-weight server if one is available for the same job. She can pre-warm the server before starting the agent. She can also read the server's logs to find what makes initialization slow. She begins with the logs, since they may show which of the other two measures makes sense.